Blood pressure will be measured at several visits in a hypertension trial, and the academic investigator planning it wonders whether missed readings have to be filled in with estimates.

They do not have to be, according to the clinical-trial-protocol skill in Anthropic's anthropics/life-sciences repository. It describes MMRM, the Mixed Model for Repeated Measures, as suited to continuous endpoints with multiple timepoints, which matches his design. MMRM includes all data without imputation.

The alternative that does fill gaps is multiple imputation. The skill describes it as MICE or a similar method, run with 20-50 imputations whose results are combined via Rubin's rules. Both approaches rest on the same premise about why data are absent, the MAR assumption. If he chooses imputation, his protocol states the method, an imputation count in that range, and the combining rule.